An indie studio generates quest scripts for its game with Claude Sonnet 5.5 and wants Claude Opus 5.6 to step in occasionally with story planning. The lead developer assumes that, because Opus 5.6 would only give guidance, only the main model's retention terms matter.

The feature for this is the advisor tool, in beta on Claude Platform: an executor model does the work and consults an advisor model mid-generation. The assumption is mistaken, though. Claude Opus 5.6 is a Covered Model, one of the models that require 30-day data retention unless the organization qualifies to use them with zero data retention. That requirement holds when a Covered Model is the advisor too.

Before naming `claude-opus-5-6` as advisor, the developer should confirm that the studio's organization or workspace meets it, either through 30-day retention or by qualifying for zero data retention with Covered Models. Otherwise the request fails.